**Claude Code and Computer Use: two applications from Anthropic**

Anthropic has built two applications that put Claude to work in a real computing environment: Claude Code and Computer Use. Each is a useful tool in its own right, and each is also a working example of an AI agent. Developers who understand how these two applications operate gain a solid foundation for building agents of their own.

*Claude Code* is an agentic coding assistant that runs in the terminal. It places Claude directly in the command line, where it helps with programming tasks. A developer can have it edit files, fix bugs, answer questions about code, and assist with development workflows.

*Computer Use* extends Claude's capabilities much further. It is a collection of tools that lets Claude interact with a full desktop computer environment. Where Claude Code lives at the command line, Computer Use concerns the desktop as a whole.

The two applications differ in the environment that each one addresses:

| Application | What it is | Environment |
|---|---|---|
| Claude Code | Agentic coding assistant | The terminal |
| Computer Use | Collection of tools for Claude | A full desktop computer |

Reading the table from right to left gives a quick way to recall them. The terminal-based Anthropic application for programming work is Claude Code, and the Anthropic tool set that opens a desktop environment to Claude is Computer Use.